Priya maintains a tutoring company's desktop app and isn't sure which way of adding video lessons suits her project. Tutors want to record sessions, see who is present and share material, all with controls that feel like part of the app. A bare join and leave button would not be enough.

The Zoom plugin for Claude, a partner-built plugin in the anthropics/knowledge-work-plugins repository, gives three signs that its Electron Meeting Embed use case is the right one:

- The developer ships a desktop app built with Electron.
- The app's workflows need native-like meeting controls.
- The app needs meeting modules beyond basic join/leave, with recording, participants, share and raw data given as the examples.

If Priya's app runs on Electron, her needs match all three, since recording, participants and share are among the modules that the use case names.